# Runbook: a slow shipping lookup under programmatic tool calling

**Setting.** A logistics assistant on the Claude API uses programmatic tool calling, so Claude Sonnet 5.6 writes a script that calls the team's shipment-status tool from a code execution container (tool version `code_execution_20260120` or later). When the script calls the tool, the response pauses until the application returns a result. The tool is sometimes slow.

**The limit to work against.** Claude's code gives up waiting for a result after about 4 minutes. The paused response carries an `expires_at` timestamp, but that time comes after the call has already timed out, so a scheduler that treats it as the due time can answer too late.

**Steps**

1. Read the log of tool calls and results to follow the flow and find the call that was answered late. If no such log exists, start recording all calls and results now.
2. Look at the `caller` field to verify that the call was programmatic.
3. Run the shipment tool independently of Claude and time it. The same standalone test belongs before programmatic calling is enabled for any tool.
4. Change the application to return each result as soon as it can, and remove any logic that waits on `expires_at`.
5. If the tool itself takes too long, consider a faster implementation.
6. Compare container IDs across the related requests to see whether the container is being reused properly.

**Tuning afterward.** Keep one container for requests that belong together, because reuse maintains state between them. When many shipments need the same lookup, batch those lookups into a single code execution where possible.